Before committing to a design, performance engineer Dmitri asks a precise question: can his host application pull partial benchmark results from a Model Context Protocol (MCP) server while the run is still going?

The relevant feature is MCP tasks, durable state machines that wrap a request for polling and deferred result retrieval, but he should know the limit. SEP-1686, the Tasks proposal created 2025-10-20, examined a test execution platform whose ideal was host application-driven polling for intermediate results, with the client notified when a long-running tool completes. The proposal stated that it did not fully support that use case. It did enable polling, and it said the Task execution model could be extended to cover the rest as future work.

SEP-1686 is a historical record of the experimental `2025-11-25` feature and omits later changes. The draft specification moves tasks into the `io.modelcontextprotocol/tasks` extension (SEP-2663).